**Several tool calls in a single step**

Claude Code has a way for Claude to group multiple tool calls, the actions it takes during a task, into one step. Claude produces a piece of JavaScript containing the calls, and Claude Code then executes that script inside your session. The feature is named Code Mode, and its status is experimental.